**Recognizing a revoked key by its shortened form**

A string like `sk-ant-api03-R2D...igAA` identifies a Claude API key in abbreviated form, with three dots standing between a leading and a trailing run of characters. It appears in the sample 200 response of Revoke API Key, the beta organization endpoint `POST /v1/organizations/api_keys/{api_key_id}/revoke` that disables keys permanently. The field carrying it is `partial_key_hint`. In the same sample, the value `"user"` sits in the `key_type` field.